**Sorting a newsroom agent's calls before deferring any**

Beatriz maintains a fact-checking agent for a newsroom and plans to defer every call that runs longer than a minute. Her agent draws on many kinds of tools, so she needs to know where deferral is possible.

Async tools on the Claude API let an application answer with `"status": "running"` now and send the output later, on a model that supports them. Only calls to custom tools that the request defines are eligible. These calls can't be async:

- calls to a server tool or to an MCP connector tool
- calls to an Anthropic-schema client tool, such as bash, text editor, memory or computer use
- calls to the wait tool, which Claude uses to wait for results
- calls made by Claude's code through programmatic tool calling
- calls whose result has `tool_reference` blocks

For that last kind, she sends the blocks in one final result, as the call's first result, once the tool has finished.